**My coworker saw an organization chooser during `ant auth login`, and I only got a workspace list. Is my install broken?**

No, both experiences are normal. The first time you sign in under an `ant` CLI profile, the browser asks you to select a workspace. People who belong to more than one Claude Console organization select the organization before that, which explains your coworker's extra screen.

If you already know the workspace ID, pass it to select the workspace directly and skip the workspace picker:

```bash
ant auth login --workspace-id wrkspc_01...
```

The choice matters however you make it. The token issued at sign-in is scoped to that workspace, so the CLI sees only the resources that belong to it and nothing outside it.